# Pre-launch checklist: a Python endpoint for Claude Managed Agents webhooks

Work through these items before starting the first session whose events you care about. Managed Agents webhooks are in beta on the Claude API and Claude Platform on AWS.

- [ ] **Pick the right workspace.** Endpoints are created on the Claude Console's Webhooks page, `platform.claude.com/settings/webhooks?workspace=default`. An endpoint belongs to exactly one workspace, so check the workspace picker first.
- [ ] **Confirm the URL qualifies.** It has to use HTTPS on port 443, and its hostname has to be publicly resolvable. If it resolves to a non-public IP address when Anthropic connects, the endpoint is disabled at once with `auto-disabled: endpoint URL resolved to an invalid address`.
- [ ] **List every event type you need.** The endpoint receives only the `data.type` values it subscribes to. An event emitted while no endpoint is subscribed to its type is never delivered, and a later subscription won't backfill it.
- [ ] **Save the signing secret.** The 32-byte secret with the `whsec_` prefix appears once, at creation. Store it securely and set `ANTHROPIC_WEBHOOK_SIGNING_KEY` to it.
- [ ] **Install and wire up verification.** Run `pip install "anthropic[webhooks]"` and use the Python SDK in your Flask handler:

```python
from flask import Flask, request
import anthropic
import standardwebhooks

client = anthropic.Anthropic()  # reads ANTHROPIC_WEBHOOK_SIGNING_KEY from env
app = Flask(__name__)


@app.route("/webhook", methods=["POST"])
def webhook():
    try:
        event = client.beta.webhooks.unwrap(
            request.get_data(as_text=True),
            headers=dict(request.headers),
        )
    except standardwebhooks.WebhookVerificationError:
        return "invalid signature", 400  # bad signature or stale payload

    print(event.data.type, event.data.id)
    return "", 200
```

- [ ] **Watch for uninterrupted failure.** An endpoint that keeps failing for a sustained period is disabled with `auto-disabled after sustained delivery failures`. What counts is how long the failures run unbroken, not how many deliveries failed. One `2xx` restarts the window, so a single intermittently failing event can't disable the endpoint.